**Our longest sessions started returning `unavailable` from cache diagnostics, though short ones are fine. Is length the issue?**

It may be. On the Claude API, the cache diagnostics type `unavailable` says that no diagnostic information could be supplied for the request. One situation it covers is a very long conversation in which the divergence from the previous request sits beyond the comparison horizon. Another is a change to a prompt-affecting parameter such as `tool_choice` or `thinking`, so rule that out too.

Nothing went wrong with the call itself; your request was processed normally and only the diagnosis is missing. When `unavailable` persists, switch to the manual troubleshooting checks for prompt caching to track down the miss.